In the Anthropic TypeScript SDK, `src/internal/` and `src/lib/internal/` mark the edge of the public API. Anything a user can import without reaching into those two directories is public, documented or not, because the package's `exports` map exposes every other module. For that reason the `CLAUDE.md` contributor guide of the anthropic-sdk-typescript repository says that new things start unexported or in `src/internal/`, and are made public on purpose.